Routing a request to the right agent pod requires remembering which pod serves which session, and that memory has to outlast a restart of the gateway, the service that does the routing. The Kubernetes tier of the Claude Agent SDK hosting cookbook keeps a session-to-pod-IP mapping in a store that writes to disk, and the gateway consults it by session ID for every incoming request. The store is Redis.